For the RFC 7523 jwt-bearer grant, an organization on the Claude API keeps a record of each external OIDC identity provider it trusts. Incoming JWTs are tied to a record by exact comparison: the token's `iss` claim has to equal the stored `issuer_url`. Each record carries a tagged `id`, for example `fdis_01SDCCSbTxrXDpWc1phhtcfK`, and the type `federation_issuer`. That record is the `BetaFederationIssuer` object, which the beta Create Federation Issuer endpoint (`POST /v1/organizations/federation_issuers`) returns.